**Questions and answers on Rising Academies' work with students and teachers**

*What problem did Rising Academies identify?*
From its work with schools in Africa, the organization recognized that many learners in most educationally disadvantaged regions advance through the curriculum without mastering critical skills. The gaps in knowledge then compound over time. Owen Henkel, Product Manager at Rising Academies, said, "When students learn in large classes, they often receive minimal individual attention." Learners consequently face complex material before mastering fundamentals, which he said was "like attempting college chemistry without the necessary background knowledge."

*Has its student tutor been studied?*
Yes. Rori, the organization's Claude-supported math tutor, was examined in school-based studies by researchers from the University of Oxford and JPAL. The studies showed a 0.3 standard deviation effect in math learning. Anthropic's customer case study treats this as equivalent to accelerating a year's worth of learning.

*What does the organization offer teachers?*
Teachers use Tari, a support tool in which 95% of interactions go through Claude. The case study calls this an AI-native experience.

*Does Tari wait to be asked?*
No. It proactively opens conversations with teachers about lesson planning, keeps a conversation going over multiple messages, and checks in if the teacher doesn't respond.

*Why does it matter that Tari's help is private?*
A teacher can get subject knowledge support without putting their professional standing at risk. According to the case study, teachers find Tari valuable for professional development, with confidential, judgment-free support for strengthening content knowledge and preparing lessons.